The `dpa-review` skill in Anthropic's claude-for-legal repository prepares material for a non-lawyer who reaches the signing step without having reviewed the Data Processing Agreement (DPA) with an attorney. In that case Claude generates a one-page brief to bring to the attorney. It covers the counterparty, the direction (whether the company is processor or controller), the terms that deviate from the team's DPA playbook and how they were resolved, any open fallback decisions, and three things to ask the attorney before executing.